**Questions and answers: Claude in HCLSoftware products**

**What changed for HCLSoftware on October 21, 2026?**
It became an Anthropic ISV partner as part of the partnership between Anthropic and HCLTech announced that day. ISV stands for independent software vendor.

**Was Claude to be embedded in every HCLSoftware product?**
The plan was for select products. These were to come from cybersecurity, automation, business process applications, and application development.

**Which products were named first?**
Three were named: HCL BigFix, which is for endpoint management; HCL AppScan, which is for application security testing; and the Actian AI analyst, which is for data and analytics.

**How large is HCLTech?**
Anthropic's announcement called HCLTech a global technology company and put it at more than 230,000 people across 60 countries.

**How did HCLTech's leadership relate its software products to its size?**
C Vijayakumar, CEO and Managing Director at HCLTech, said: "Few technology companies combine the scale of a global systems integrator with the product depth of an ISV." In his view, that combination gives HCLTech "a rare advantage to securely engineer and deploy Agentic AI at scale and deliver the business outcomes that matter most to our clients." He added that the partnership with Anthropic further strengthens HCLTech's capabilities to achieve this.